**Doesn't `last_checked_at` refresh every 24 hours?**

*I wrote a test asserting that it's never older than a day for our Amazon S3 bucket in Enterprise Frontier Safeguards. The test fails now and then.*

The assertion is too strict. For a customer-owned Amazon S3 bucket in Enterprise Frontier Safeguards (EFS, in beta), the Admin API sets `last_checked_at` (when the latest check ran) and `healthy` (whether it passed) at three points. The first is when the bucket is activated. The second is when it passes Anthropic's check before being attached as `safeguards_storage`. The third, on Claude Platform, is when the daily check reaches a result. On a day with no result, both fields keep their old values, so `healthy` can remain `true` for a bucket that has stopped working.